Say an integration has a field for an API key and no way to supply a short-lived access token, yet it needs to send `POST /v1/organizations/workspaces/{workspace_id}/members` to the Claude Admin API. That request is a sensitive action, so keys are refused by default. An organization admin can permit it, knowing that someone holding a leaked key would be able to perform sensitive actions too, and should withdraw the permission when no tool or job depends on it. The control is on the Claude Console's Security page, labeled **Allow API keys to perform sensitive actions**.